**Q: I run onboarding at my company and I'm curious. What does Anthropic teach its own new hires about AI?**

According to Anthropic's August 20, 2026 post on Claude Academy, onboarding teaches all employees three things: the 4D AI Fluency Framework, best practices on managing what agents know, and how fast the AI exponential moves. New employees also practice making intentional decisions about which tasks AI should do and which they should do themselves. They learn the mistakes that AI tends to make, so that they can review AI-generated work more effectively. Anthropic says the instruction in Claude Academy, its AI education offering for users, mirrors this approach to educating its own employees.